**Case study: two teams, one upgrade to Claude Fable 5.2**

A logistics company ran two assistants on Claude Fable 5.1 through the Claude API and planned to move both to Claude Fable 5.2. Each team examined the prefix check, the API's test of whether anything before a thinking block (a block of model reasoning) has changed since the model produced it.

The dispatch team used the Claude Agent SDK. When that SDK, Claude Code, claude.ai or Claude Managed Agents builds the requests, the prefix check changes nothing, so the team closed that item.

The warehouse team assembled requests in its own code and had to look closer. Custom code is unaffected only when it holds `system` and `tools` constant for the whole conversation, only adds to `messages`, and returns each assistant turn exactly as received, with every block in its original order. The warehouse code removed a tool from `tools` once a shipment was booked. On Claude Fable 5.2 and Claude Mythos 5.2, that edit fails the check, and the request gets a 400 error reading `The block is bound to a different conversation`. Code that alters the system prompt, tools or history needs testing before it leaves Claude Fable 5.1 or Claude Mythos 5.1, and this team's tests caught the failure.

Both teams then reviewed two tool changes. Claude Fable 5.2 returns an error for the earlier `computer_20251124` computer use tool on every platform except Amazon Bedrock, which affected the warehouse team's Claude API calls. With the advisor tool (beta), where an executor model consults an advisor model, a Claude Fable 5.2 executor needs a Claude Fable 5.2 or Claude Mythos 5.2 advisor. Neither assistant used it.